Whether a company reaches Claude directly or through AWS, Google Cloud or Microsoft, one API is listed for multilingual work in every case. It covers all Claude models on Microsoft Foundry, Amazon Bedrock, Amazon Bedrock (bedrock-runtime), Claude Platform on AWS, both versions of Claude Models on Google Cloud (Anthropic managed and Google managed), and the Claude API, which makes seven platforms in total. That common route is the Messages API, where multilingual support, Claude's ability to work across languages, shows as Available.